Sophisticated analysis can reach organizations of every size, including those without large technical teams, when AI tools are built to augment people and keep them in the loop. Anthropic's customer case study makes that claim about the philosophy of a philanthropy that built a financial due diligence tool on Claude. Sabra Williams, IT Manager at the United Way of Greater Philadelphia and Southern New Jersey, said the tool produces a report "that's easily interpretable to all, even those without an extensive finance background." That tool is Grant Guardian, and its maker is the Patrick J. McGovern Foundation.